**What am I actually trading when I change effort on Claude Opus 4.8, and where do sensible people start?**

The effort parameter sets the balance between intelligence and token spend. Turning it down costs some capability and buys faster responses and lower cost. Choose a starting point by workload:

- For coding and agentic use cases, begin at `xhigh`.
- For most work where intelligence matters, treat `high` as the floor.

Those are starting points for Claude Opus 4.8 and you can move from them. The full set of levels is `max`, `xhigh`, `high`, `medium` and `low`, and trying the others on your own tasks is how you fine-tune token usage against the intelligence you need.